**Questions and Answers: Concepts, Queries and Boards in the Honeycomb Plugin**

*Which skills does the Honeycomb plugin list?*
The Honeycomb plugin in the Claude plugin marketplace lists six skills: observability-fundamentals, metrics-queries, create-honeycomb-board, otel-instrumentation, otel-genai-instrumentation and beeline-migration. The answers below concern the first three.

*Which skill explains observability itself?*
That is observability-fundamentals, which covers the first principles of the subject. Its topics are wide events, high cardinality, the core analysis loop, events vs metrics vs logs, and the way instrumentation connects to debugging.

*Are metrics queried the same way as traces and events in Honeycomb?*
No, according to the metrics-queries skill. It states that the rules for querying OpenTelemetry metrics datasets in Honeycomb differ from the rules for trace/event datasets.

*What is off limits on a metrics dataset?*
The metrics-queries skill names five forbidden items: CONCURRENCY, RATE_MAX, RATE_AVG, RATE_SUM and bare COUNT. The prohibition is stated for metrics datasets.

*How do the fundamentals and metrics skills relate?*
The observability-fundamentals skill treats events vs metrics vs logs as a matter of principle. The metrics-queries skill deals with the practical rules for querying one of those kinds of data, metrics, in Honeycomb.

*Can the plugin produce a dashboard?*
Yes. In Honeycomb a dashboard is called a board, and create-honeycomb-board is the skill that designs and creates one, with queries and SLOs (service level objectives). Among its trigger phrases, the example wordings listed for the skill, are "create a Honeycomb board", "build a dashboard" and "make a board".